`anthropic_beta_deployment`, the Anthropic Terraform provider's beta resource for a scheduled deployment in Claude Managed Agents, is listed as usable on Claude Models on Google Cloud (Anthropic managed) and not on Claude Platform on AWS. The same holds for two data sources, `anthropic_rate_limits` and `anthropic_workspace_rate_limits`. These three types are the whole difference: every other type listed for one of the two platforms is also listed for the other.